**Why one custom tool has no handler in the fraud-review agent**

Handing a case to a person is handled differently from fetching or writing data. In the Claude Cookbook's MongoDB Atlas fraud-review agent for Claude Managed Agents, five data tools each have a host-side Python handler. A call to escalate a case goes another way, because the gate loop routes it to the human resolver. For that reason the `escalate` tool has no entry in the `HANDLERS` map, and the omission is intentional.